**`redacted_thinking` blocks in tool-use conversations**

`redacted_thinking` is a content block type that the Claude API can return under extended thinking, alongside ordinary `thinking` blocks. Its content isn't human readable, but it must still be kept in the conversation history. Code that combines extended thinking with tools therefore has to handle both types and send both back on follow-up requests. This Python SDK loop tells them apart for display without removing either from `response.content`:

```python
for block in response.content:
    if block.type == "thinking":
        print(block.thinking)
    elif block.type == "redacted_thinking":
        print(f"[Data length: {len(block.data)}]")
```